**Trying ideas without rereading a huge file**

Amara studies bird migration from a very large file of GPS tracks. With her own scripts, every small change means rereading the whole file, so she crams all her questions into one long run.

Claude Science in Claude makes that workaround unnecessary. While Claude works, her data stays loaded from one step to the next. She can have Claude load the tracks, filter them, and then try a different model on the earlier results without waiting for the large file to load again.

When a chat is idle, data loaded in memory may be cleared, and Claude can load it again. If she often steps away mid-analysis, she can run code on her own computer instead of the default, Anthropic's cloud, because data stays loaded longer there.